A view that happens on a Monday might not be visible to the customer until Wednesday, assuming all three are business days. SIEM (security information and event management) rules and scheduled exports that expect immediate arrival can miss such a record, so they should look back 2 business days. The delay reflects the delivery commitment of Access Transparency, which reports human access by Anthropic personnel to the Compliance API Activity Feed within 2 business days of the access.